**Emptying the work queue from Go**

*My Go service gets the `session.status_run_started` webhook. What's the idiomatic way to process whatever is queued for our self-hosted Claude Managed Agents environment and then stop?*

Build a work poller and service its items one at a time. The Go SDK has no `RunOne` convenience, so claiming and handling are separate steps:

```go
poller := environments.NewWorkPoller(ctx, client, environments.WorkPollerOptions{
	EnvironmentID:      environmentID,
	EnvironmentKey:     environmentKey,
	BlockMs:            param.Null[int64](),
	ReclaimOlderThanMs: param.NewOpt[int64](2000),
	Drain:              true,
	AutoStop:           param.NewOpt(false),
})
```

Call `worker.HandleItem` once for each `poller.Next()` item. A null `BlockMs` makes the poller non-blocking, `Drain: true` stops it when the queue is empty, and `AutoStop` is false because the handler force-stops the item. Do this work in a goroutine off `context.Background()`, after acknowledging the webhook.